To write a test fixture for a museum network's staff-tools backend, a developer needs the exact request and reply for reading what members have told Claude to do by default.

The Compliance API's user preferences endpoint (beta, Claude Enterprise organizations only) takes a Compliance Access Key with `read:compliance_user_data` in the `x-api-key` header, plus an `anthropic-version` header. The organization's UUID goes in the path:

```bash
curl --fail-with-body -sS \
  "https://api.anthropic.com/v1/compliance/organizations/91012d09-e48b-438e-a489-1bebfd8fa6f9/user_preferences" \
  -H "x-api-key: $ANTHROPIC_COMPLIANCE_ACCESS_KEY" \
  -H "anthropic-version: 2026-10-21"
```

```json
{
  "data": [
    {
      "user": {
        "id": "user_01WxYzAbCdEfGhJkMnPqRsTu",
        "email_address": "priya@example.com"
      },
      "conversation_preferences": "Keep answers brief and cite sources.",
      "cowork_global_instructions": null
    }
  ],
  "has_more": false,
  "next_page": null
}
```

Each record in `data` nests `id` and `email_address` under `user`. Next to it sit `conversation_preferences`, from **Instructions for Claude** in claude.ai, and `cowork_global_instructions`, from **Global instructions** in Cowork. The top-level `has_more` and `next_page` fields drive pagination.